Halfway through a billing cycle on Claude Pro, which she pays for on the web, backend developer Mei received a present from her cofounder: the higher Max plan. She has held off accepting it, worried about losing the Pro days she already paid for and about what happens to her plan afterward.

Both worries are covered by how a Claude gift subscription treats this case. When a web Pro subscriber redeems a Max gift, the account moves to the Max plan for the gift duration. Unused time from the Pro billing cycle is added as account credit, and the Pro subscription resumes once the gift ends. Mei can redeem on the web by clicking "Redeem your gift" in the email, signing in, and confirming.